A latency lever on Claude Platform is a feature, model or setting that can shorten the wait, and there are five ways it can do so. It can reduce the number of calls. It can shorten time to first token (TTFT). It can cut the number of output tokens. It can make output arrive faster. Or it can reduce the time spent outside the model. An unfamiliar option is worth considering as a lever if it could produce any one of these effects.